**Rules for an endpoint's `url`**

`url` on an organization webhook endpoint (Claude API, beta header `webhooks-2026-10-07`) tells Anthropic where to send events. The value must use HTTPS on port 443 and a public domain name; an IP address isn't accepted. Within one organization, two enabled organization webhook endpoints can't share the same value. A valid example:

```json
{
  "url": "https://example.com/anthropic-webhooks"
}
```